While reviewing applicants for a front desk role, a veterinary clinic owner notices that one person was out of work for two years. She asks Claude whether that should lower the candidate's ranking. Under the hiring-screener skill in Anthropic's small-business plugin, Claude is to say plainly that the gap cannot be scored and offer the legitimate version, which is an interview question it can draft for her. The gap is never a score.

Had she not mentioned it, Claude would have stayed quiet, because the skill's instruction is "Never raise the gap yourself." The rule belongs to the skill's warning against scoring things the rubric (the role's named criteria) does not include. The skill holds that several such factors are unlawful, all are noise, and an owner cannot see their effect because the score looks the same either way.